**LIKE and the regex syntax of five SQL dialects**

`LIKE` is listed for string matching under all five dialects in the SQL dialect reference of the data-context-extractor skill (data plugin, Anthropic's knowledge-work-plugins repository): BigQuery, Snowflake, PostgreSQL/Redshift, Databricks/Spark SQL and MySQL. Regular-expression matching, by contrast, has a different spelling in each one, as a function in BigQuery and Snowflake and as the tilde operator in PostgreSQL/Redshift.

```
BigQuery:              REGEXP_CONTAINS(col, r'pattern')
Snowflake:             REGEXP_LIKE(col, 'pattern')
PostgreSQL/Redshift:   col ~ 'pattern'
Databricks/Spark SQL:  RLIKE
MySQL:                 REGEXP
```